**iTerm2 and Terminal.app with Claude Code's OSC 52 copying**

iTerm2 and macOS Terminal.app are two terminals that may not act on OSC 52, the escape sequence Claude Code sends to deliver copied text when it runs on a remote machine over SSH. iTerm2 ignores the sequence until you enable **Settings > General > Selection > Applications in terminal may access clipboard**. Terminal.app on macOS does not support OSC 52.